# Pull request: add a "Previous" button to the session panel

**What changes.** Our support console lists the Claude Managed Agents (beta) sessions of one agent through the Python SDK. Until now it iterated the page object directly, which suits forward-only traversal. Operators asked to step back, so the panel now handles the cursors itself.

**How it works.** Every listing response carries two cursors, `next_page` and `prev_page`. No separate parameter exists for going backward: both cursors are sent as `page`. In this sketch, `client` is the SDK client and `agent` is the agent on display.

```python
first_page = client.beta.sessions.list(limit=1, agent_id=agent.id)
second_page = client.beta.sessions.list(
    limit=1, agent_id=agent.id, page=first_page.next_page
)
previous_page = client.beta.sessions.list(
    limit=1, agent_id=agent.id, page=second_page.prev_page
)
for listed_session in previous_page.data:
    print(f"{listed_session.id}: {listed_session.status}")
```

The sessions of a page sit in `.data`, and each one exposes `.id` and `.status`. The low `limit=1` forces several pages and assumes the agent has at least two sessions.

**Button state.** "Previous" is disabled when `prev_page` is `None`, the Python form of `null`, because that value identifies the first page.

**Interaction with the sort switch.** The panel lets operators flip between newest first (`desc`, the default) and oldest first (`asc`), both by creation time. Cursors are opaque and carry the `order` of the request that created them, and the API answers with a 400 error if one is reused under the other direction. The switch therefore discards both stored cursors and requests the listing again without `page`.

**For reviewers.** Please flip the switch while on the second page and confirm that no old cursor is sent.